**Branching walkthrough: getting a Covered Model running on Claude Models on Google Cloud (Google managed)**

Covered Models require 30-day data retention unless you qualify for zero data retention. Claude Opus 5.6 is one of them. Follow the branch that matches your project.

**Is the model Claude Opus 5.6?** If it is a different Covered Model, open its page from Google Cloud's "Anthropic's Claude on Google Cloud models" and follow the steps there to enable it. Otherwise, continue.

**Do you need zero data retention?** If so, leave data sharing off and contact your Google Cloud or Anthropic account team, because data sharing gives Anthropic access to your prompts to the model and its responses. Approved projects are exempt from the data sharing requirement. For everyone else, requests return a 403 error containing `requires data sharing` until the setting is on.

**Does VPC Service Controls protect the project?** It blocks data sharing by default, so file a support case with Google Cloud to allow it.

**Do you have a private offer?** Both paths begin with consenting to the Advanced AI Safety Addendum for the project in Model Garden. Without a private offer, click **Enable** on the Claude Opus 5.6 model card, answer the questions, and accept the terms. With one, accept it in Cloud Marketplace and call the `enableModel` API to enable the model's location.

**Which locations do you call?** Each one, such as `global` or `us`, needs its own `setPublisherModelConfig` request for `claude-opus-5-6` with two fields:

| Field | Value |
| --- | --- |
| `publisherModelConfig.dataSharingEnabledProvider` | `ANTHROPIC` |
| `updateMask` | `dataSharingEnabledProvider` |

Include `updateMask` every time, or the request replaces your other settings for the model.